**Q: When a new Claude Code managed-settings profile is created, I expected the Compliance API event to contain the actual settings so I could read them. Where are they in the record?**

They aren't in it. The activity `org_claude_code_managed_settings_profile_created`, listed by `GET /v1/compliance/activities` in the Claude Compliance API, records that a managed-settings profile was created for the organization. It refers to the profile's contents by identifier and version only, and the settings document itself is not part of the activity record.

What you get is `profile_id`, the created profile's tagged ID in the form `cmsp_...`, and `current_version`, a number giving the profile's initial version. The record also has an `actor` and may include `attestations`, an optional array of objects.